The ZDR lockdown policy on Claude Platform on AWS, named for Zero Data Retention, contains a Deny on `CreateBatchInference` and `CreateFile` and no Allow. Attached alone, it leaves the principal without any permission, so even `CreateInference`, the action behind `POST /v1/messages`, is not granted. It is meant to be paired. Suitable partners include the managed policy `AnthropicInferenceAccess` and a custom policy that allows synchronous inference on a single workspace.